# What the self-hosted Agent Proxy leaves open around a Claude Code session

The self-hosted Agent Proxy, in public beta, carries traffic for Claude Code sessions on runners that you host. By default a runner that has the proxy's address registers through it, and the proxy keeps the Anthropic tokens for that runner and its sessions in memory. Several routes out of a session remain that the proxy does not close, and an administrator has to plan for each one separately.

**The Anthropic API.** The runner egress rule blocks runner traffic that skips the proxy. Wherever that rule allows the Anthropic API, a session can call it with no proxy in between. A runner that registers directly with Anthropic is one such case, because it needs that access. For as long as the access is open, the proxy is not a dependable limit on where sessions send data.

**The runner's secret, environment and files.** Sessions run as the same user as the runner. A session can therefore read the secret that the runner starts with, and it may also be able to read the runner's environment and every file available to that user. Some tokens on the runner work without the proxy too, among them that secret and some of a session's own tokens. The response is to leave the egress rule in force and to limit the runner's privileges, secrets and host access.

**DNS, cloud metadata and the pod's node.** Block DNS and the cloud metadata server for whichever account or pod the sessions run as. Kubernetes adds a further gap: with some network plugins a pod can still reach the node it runs on. Test these paths to confirm that they are closed.